**Vaults: the environment variable credential type and its limit**

Vaults in Claude Managed Agents (beta) can hold environment variable credentials, and this feature is tied to the cloud environment, the option in which Anthropic runs the session's sandbox. Selecting a self-hosted sandbox, where tools and code run on your own worker and infrastructure, means giving it up. These credentials are separate from the ones your application uses (an API key, AWS credentials, or Google Cloud credentials), which carry over when you switch.